**Who acts at each stage of becoming an EFS platform on Amazon Bedrock**

A company that serves Claude to its own end customers through Amazon Bedrock becomes an Enterprise Frontier Safeguards (EFS) platform in four stages. The `aws bedrock` trusted access program commands along the way all take `--region us-east-1`.

| Stage | Actor | Action |
| --- | --- | --- |
| 1. Apply | The company | Enable federation, start the application, finish it in the Verification Portal |
| 2. Approval | Anthropic | Review the application |
| 3. Opt out | The company | Turn off EFS and Enterprise Data Controls for the account, which could also end its zero data retention |
| 4. Enroll | The company | Enroll the account in `anthropic-efs-platform` |

Stage 1 moves between two systems. In AWS, an operator whose role has `sts:GetWebIdentityToken` and `sts:TagGetWebIdentityToken` first turns on outbound identity federation, the mechanism by which AWS confirms account ownership to Anthropic, and then starts the application:

```bash
aws iam enable-outbound-web-identity-federation

aws bedrock start-trusted-access-program-account-application \
  --program-identifier anthropic-efs-platform \
  --region us-east-1
```

The response contains an `applicationToken`. Within an hour, someone opens the following link, which must be treated as a secret:

```text
https://portal.anthropic.com/partner-login/aws#applicationToken=<application token>
```

In the Verification Portal, that person signs in to the Anthropic organization that will hold the user profiles, the records that identify each end customer to Anthropic. They link the AWS account, apply to be a platform, and accept the EFS terms for customer use. The choice of organization deserves care, since the company can't unlink the AWS account by itself afterward.